Fitting in with existing code matters more than any particular format when adding an eval to a Claude project. Look at how the repo already runs things: an all-pytest project calls for a pytest test, while a project with Click command-line tools collected in `scripts/` calls for another Click CLI. No fixed form is required of the eval runner, only that it be simple and match its surroundings.